**New to Cowork here. Where do I hook it up to the other systems we use, and who decides what it can get into?**

The feature you want is called connectors. In Claude Cowork, go to **Customize → Connectors** to set them up. Connectors let Cowork work directly with your systems, which makes it more powerful for jobs such as preparing an interview debrief brief from a panel's scorecards.

On the second question, you do. Permissions and access for connected tools in Claude Cowork are under your control.